Files are common to all the agents in a Claude Managed Agents (beta) workflow run, while conversations are separate. In a run that reviews contracts, for instance, every agent thread works with one set of files, and a memory store mounted by the session is part of that set, yet each thread has a conversation history of its own. The files are shared because the threads of a run, which executes the workflow program the agent wrote, all work in the session's sandbox.